The response that Google Cloud's Vertex AI sends to the developer's server after Claude finishes generating has three parts. Message is the generated text. Usage is the count of input and output tokens. Stop reason explains why the model stopped generating. The server forwards the generated text to the client application, where it appears in the chat interface, while the metadata helps with monitoring usage and understanding model behavior.